**Q: I'm new to the S&P Global plugin's tear-sheet skill and expected an acquisition profile to list the target's CEO and CFO. There's a Management Team table in the Corp Dev version, right?**

No. The Corporate Development (Corp Dev) template in the anthropics/financial-services repository tells Claude, in bold, "Do not include a Management Team table." It gives two reasons. First, no S&P Global tool returns executive data, a point it ties to the skill's Data Integrity Rule 10. Second, management names taken from training data will be stale. People still come up in a different form: key-person dependency is one of the key risks listed under Integration Considerations, and key-person retention risk is a suggested diligence item.